Titles that state the takeaway, axes with units and a one-sentence caption saved in `figures/captions.json` are required of every forecast chart in a Clinical Trial Forecast report. The charts are matplotlib PNGs at 150 dpi placed in `figures/`, alongside any earlier ones that remain correct. There are eight: `tornado.png`, `pts_vs_n.png`, `endpoint_binding.png`, `epistemic_decomposition.png`, `winners_curse.png`, `pos_sensitivity_curve.png`, `anchor_convergence.png` and `effect_waterfall.png`. The list comes from the skill's `sim_finalize` prompt in the anthropics/life-sciences repository.